**A shortcut that saves the wrong value**

A colleague tells Hana, an analytics lead, to hook the reporting API up to Claude Tag, Claude in Slack, by giving it the id of a key their own proxy holds. The custom connector form shows her only a plain value field, and she is about to type the id there.

She shouldn't. A secret reference, an id that points to an entry in the self-hosted Agent Proxy's secrets file, needs the **Use secret references from your self-hosted agent proxy** checkbox selected. If the checkbox isn't on the form, a reference typed into the value field is saved as the secret itself.

The checkbox appears only to someone with permission to manage the whole organization, once a self-hosted environment has an Agent Proxy key that isn't revoked or expired. Hana lacks that permission, so she asks someone who has it to save the credential.